Dmitri keeps an internal catalog of the software his marketing agency is considering. For each Claude plugin, he records the exact names of the tools it lists. The next entry is ThoughtSpot's AI data analyst, and he needs to know how many tools to write down and how each one is spelled.

The Claude marketplace listing for ThoughtSpot Spotter answers this under the heading "Tools," where it names five:

```
check_connectivity
create_analysis_session
send_session_message
get_session_updates
create_dashboard
```

All five names are lowercase, with words joined by underscores. Three of them contain the word "session": create_analysis_session, send_session_message and get_session_updates. The other two are check_connectivity, which comes first in the list, and create_dashboard, which comes last. Dmitri copies the five names into his catalog from claude.com/marketplace/plugins/thoughtspot-spotter, the page where Spotter by ThoughtSpot is listed.